# Questions and answers: setup and events in the Zoom Meeting SDK React Native bridges

The answers below come from `native-bridge-notes.md`, a Meeting SDK reference file in the Zoom plugin. That plugin is a partner-built Claude plugin kept under `partner-built/zoom-plugin` in the anthropics/knowledge-work-plugins GitHub repository. "Bridge" refers to the native Android or iOS code through which the React Native wrapper reaches the Zoom SDK.

**Which `wrapperType` does the Android side use?**
It uses 2. According to the notes, the Android bridge sets up the SDK through `ZoomSDK.initialize(...)` with `wrapperType = 2`.

**What does the iOS side set up?**
Two components are initialized on iOS: `MobileRTC` and the auth service. Authentication goes through `sdkAuth`, which is called with a JWT, a JSON Web Token.

**Does the Android bridge emit events to the app?**
Its event emitter list is currently empty. The bridge does expose lifecycle hooks, so the gap that the plugin records concerns the emitter list and not the hooks. The word "currently" is the plugin's own and describes the present state of the bridge.

**What kind of API is the wrapper in practice?**
The Zoom plugin characterizes it as currently behaving like a command-based API, one in which the app issues commands and works from their results. Event exposure across the two platforms is described as limited.

**Where should meeting state be handled?**
The plugin advises handling it in the app itself. Developers are told to build app-level state handling around two things, command results and native UI transitions.